The tool runner in Claude's SDKs is a beta helper that runs your tools when Claude calls them, handles the request/response cycle and manages conversation state. Enabling its streaming mode lets your code process each turn's response incrementally. Each iteration of the runner then yields a stream object, and you iterate that object to read its events. Streaming works with the Python, TypeScript, C#, Go, Java and Ruby runners. The PHP runner doesn't currently offer it, and the Rust SDK has no tool runner.